Pooled budgets in Claude come with email alerts that track how much of a budget has been consumed. The alerts are sent at 50%, 75%, 95%, and 100% of a budget, and the recipients are admins with billing permissions. A pooled budget is a single monthly amount that a group shares, a feature Anthropic lists for the Enterprise account type.